Dalia manages purchasing for a furniture importer whose company reaches Claude through Amazon Bedrock. Some of her requests are quick questions and others are longer jobs, and she is tired of deciding which mode to open before she has written a word.

Unified Claude removes that first decision. It is a way of using Claude Desktop that combines chat and Claude Cowork, so Dalia types into one message box without first picking either of them. What happens next depends on her device. If it can run Cowork, her message starts a Cowork session that follows her Cowork settings, and if it cannot, the message starts a chat. Unified Claude is on by default in current versions of Claude Desktop for organizations that use Amazon Bedrock, Google Cloud, or Microsoft Foundry.